The Anthropic-held OAuth client of a Claude connector, set up under the `oauth_anthropic_creds` type, is shared by claude.ai on the web, Claude Desktop, Claude mobile and Cowork. Claude Code is the exception and doesn't use it. Claude Code identifies itself with its own Client ID Metadata Document (CIMD) and uses a loopback redirect, so a developer of a remote MCP server has to plan for it separately.